Some code-review setups want finding and filtering done together in one pass. A qualitative word like "important" does not spell out where the cutoff lies, so the prompt should describe what qualifies and what may be skipped:

```text
report any bugs that could cause incorrect behavior, a test failure, or a misleading result; only omit nits like pure style or naming preferences.
```

Stating a concrete reporting threshold like this one is the approach Anthropic recommends whenever Claude Opus 4.8 is expected to self-filter its review findings.